**Q: I'm new to Zoom development and honestly a bit worried. If I run `/start` from the Zoom plugin, will Claude bury me in a list of every Zoom product or quiz me with lots of questions?**

The skill's operating rules steer away from both. In the partner-built Zoom plugin for Claude (anthropics/knowledge-work-plugins), the first rule of the `start` skill reads "Prefer one clear recommendation over a product catalog dump." Claude is meant to give you a single recommended path instead of a survey of Zoom's offerings. The second rule limits questions: Claude should ask a short clarifier only when the route is genuinely ambiguous. If your request clearly fits one route, the rules call for no clarifying question.